A newly hired privacy lead is building her team's first watchlist for the US and the EU and does not know where to begin among dozens of regulators. The Regulatory Source Catalog for the reg-feed-watcher skill, part of Anthropic's claude-for-legal regulatory-legal plugin, suggests a starter pack for a privacy-focused in-house team. On the US side it includes the Federal Register with FTC and HHS/OCR agency filters, FTC RSS, the CFPB, the California AG, the CPPA by email and the New York AG as a page watch. On the European side it includes the EDPB, the ICO, the CNIL and DPC Ireland as a page watch. IAPP and FPF complete the pack as secondary sources. The email and page-watch entries exist because no public RSS feed was located for the CPPA, the New York AG or the DPC.